**Q: We run one Opus service and one Sonnet service. Should a prompt cleanup after migration help both equally?**

On cost it did in Anthropic's test, but not on accuracy. The August 2026 support-desk evaluation audited system prompts written for older models, using 44 tickets with deterministic grading. The audit took 14% off the cost per ticket in both migrations: Claude Opus 4.8 to Claude Opus 5, and Claude Sonnet 4.6 to Claude Sonnet 5.

Only Claude Opus 5 also improved in accuracy, resolving 97% of tickets correctly compared with 92% before. That gain has a 95% confidence interval of 3 to 8 points. The Sonnet accuracy differences were within noise, so the measured benefit on Claude Sonnet 5 was lower cost at the same accuracy.